The model selector in Claude's voice mode (beta) switches models during a spoken conversation. Tap or click it while voice mode is on, then choose a model such as Sonnet, Opus, or Haiku. The choice is made without picking a specific generation. The models on offer follow the user's plan, and Claude Fable is not currently available in voice mode.